**Where installation steps go for Slack sessions**

Deciding where to put setup for `@Claude` in Slack depends on its scope. If it concerns one repository, it goes into install steps in `CLAUDE.md`. If every session in the channel should begin with something installed, it belongs on the environment that those sessions use, where an admin manages it. The Claude Tag feature for this channel-wide case is the environment's setup script.